MEDIA_CONTENT_TYPE_TEXT, content type 5, is the type that Zoom RTMS uses for both transcript and chat data, each delivered as JSON text. According to the Zoom plugin for Claude, a transcript message has the fields `user_id`, `user_name`, `text`, `timestamp` and `is_final`. The `is_final` field is true for finalized segments.

```json
{
  "user_id": "user_id",
  "user_name": "Speaker Name",
  "text": "Transcribed text content",
  "timestamp": 1234567890,
  "is_final": true
}
```